Spend in the Claude API's beta Get Cost By Dimension report falls into four components: tokens, web search, code execution and session usage. A row states its component in `group.cost_type` as `tokens`, `web_search`, `code_execution` or `session_usage`, and a null there means the row is the combined total. Token cost divides further into `uncached_input_tokens`, `output_tokens`, `cache_read_input_tokens`, `cache_creation.ephemeral_5m_input_tokens` and `cache_creation.ephemeral_1h_input_tokens`. That finer split is reported in `group.token_type`, which is null whenever `cost_type` is anything other than `tokens`. Grouping by either field makes `cost.requests` null.